An inventory agent at a grocery wholesaler has been flagged as high risk. The developer on call sees the row in the console of the company's self-hosted Claude Managed Agents server, but the row alone doesn't tell him what happened. His first instinct is to export every transcript from the week and search them by hand.

Risk detection, which reviews agents' recent sessions in self-hosted Claude Managed Agents, already holds the details. On the **Risk detection** page, each row stands for one risk and one agent. The developer selects the risk, then selects a session. That view gives him three things: the finding, the evidence for it, and a recommended fix. He can read the evidence to judge what the inventory agent did in that session and use the recommended fix as his starting point.